Incidents and alerts each have two tools in a Claude plugin for observability data. The incident pair is `list_incidents_v1` and `get_incident_details_v1`, and the alert pair is `get_alert_event_details_v1` and `manage_alerts`. Alongside these, the toolset also holds `get_datetime` and `manage_parsing_rules`. All six belong to the Coralogix plugin, found in the Claude marketplace at claude.com/marketplace/plugins/coralogix.